**Code review: preparing the fraud-review agent for production**

The change under review adapts the Claude Cookbook's Python fraud-review agent, which runs on Claude Managed Agents with MongoDB Atlas as its data store.

**Comment 1: leave `escalate` out of `HANDLERS`.** The patch adds an `escalate` entry to `HANDLERS`, the map from custom tool names to host-side functions, on the assumption that it was forgotten. The omission is deliberate. `HANDLERS` covers the five data tools only, and the gate loop sends `escalate` to the human resolver instead of a handler.

**Comment 2: replace the streaming loop.** The patch keeps the notebook's simple streaming loop, which is intended for development. The session itself waits durably, idling server-side via `requires_action` until the application responds. For production, drive it from a durable backend with the webhook pattern.

**Comment 3: keep credentials on the host.** The patch copies `MONGO_URI` into the agent's environment. In this design Anthropic runs the agent loop and our process runs the data path, so neither `MONGO_URI` nor the embedding key should enter the agent or its sandbox.

**Comment 4: do not store the signing key.** The patch saves `ts_private_key` in the collection. That key signs AP2 (Agent Payments Protocol) mandates, the credentials proving a user authorized a payment, with the notebook acting as the "Trusted Surface". The original generates a new keypair each run and attaches signed mandates to the pending cases listed in `PENDING`; `AGENT_PK` is the hex-encoded public key.

```python
ts_private_key = ec.generate_private_key(ec.SECP256R1())
mandates = attach_mandates(coll, PENDING, agent_pk=AGENT_PK, ts_private_key=ts_private_key)
```

The private key belongs in local Python state only. It must not reach the agent, a tool result or the database.